`AskUserQuestion` is the tool that the `claude-api` skill's `/claude-api build-eval` workflow uses to get decisions from the user. One call can batch up to four related questions, and each question carries two to four options. The tool appends a free-text "Other" option automatically, so the caller should not add its own. `AskUserQuestion` may be unavailable in headless runs, and in that case the workflow falls back to asking one short question at a time.